# Decision guide: does the performance comparison belong in this drift analysis?

In Anthropic's Claude for Financial Advisors plugin, the `portfolio-rebalance-review` skill's template `drift-analysis.md` has an optional line named "Performance comparison". It sets the household's current book of holdings against the proposed book. Four questions settle whether the line appears and what it says.

**1. Is this a full rebalance prep?** The comparison sits inside the Before / After section. That section and Draft Rebalance Plan exist only on a full rebalance prep, and an analysis-only pass omits both. With no Before / After section, there is no comparison.

**2. Did the advisor ask for it?** The current-against-proposed comparison is included only when the advisor requested it.

**3. Was the proposed book saved?** This condition applies together with the request. If the advisor asked but the proposed book was not saved, the line stays out.

**4. Did a new holding shorten the history?** The comparison reports the periods for which both books have history and the difference between them. Where a recently added holding narrowed that shared window, the document has to say how short the window is.

When the line is included, its meaning is limited to the past. The template's own wording is: "This is how the proposed allocation would have behaved over a period that has already happened, not a claim about how it will behave." The plugin describes its work as educational and operational support for advisors, not investment, legal or tax advice, and the recommendation remains the advisor's.